Claude Opus 5.6 (`claude-opus-5-6`), Claude Fable 5.2 (`claude-fable-5-2`), and Claude Mythos 5.2 (`claude-mythos-5-2`) have one property in common: each runs with adaptive thinking always on. These are the three models suited to the capability-first approach on Claude Platform, which starts with a highly capable model and optimizes for efficiency afterward. Claude Mythos 5.2 is available only to organizations verified through Anthropic's verification programs.